# Code review: a setup script for Claude apps gateway on AWS

A teammate submitted this preamble for Anthropic's AWS example deployment of Claude apps gateway, which forwards Claude Code requests to Amazon Bedrock. The team plans to deploy in a non-US region.

```bash
export AWS_REGION=<non-us-region>
export VPC_ID=<your-vpc-id>
export PRIVATE_SUBNETS=<subnet-id-a>
```

**`ACCOUNT_ID` is missing.** The example's commands read four variables: `AWS_REGION`, `ACCOUNT_ID`, `VPC_ID` and `PRIVATE_SUBNETS`. Add this line:

```bash
export ACCOUNT_ID="$(aws sts get-caller-identity --query Account --output text)"
```

**Only one subnet is listed.** The variable takes two private subnets in different Availability Zones, quoted and space-separated: `"<subnet-id-a> <subnet-id-b>"`. To find them, get the VPC ID from `aws ec2 describe-vpcs`, then print each subnet's ID, zone and CIDR:

```bash
aws ec2 describe-subnets --filters "Name=vpc-id,Values=<your-vpc-id>" \
  --query 'Subnets[].{ID:SubnetId,AZ:AvailabilityZone,CIDR:CidrBlock}' --output table
```

**The region needs follow-up changes.** The example assumes a US region, such as `us-east-1`, where Bedrock serves the Claude models you need. The gateway's built-in model catalog maps to `us.anthropic.*` inference profiles, and those are the ARNs that the IAM policy grants. To stay in a non-US region, add a `models:` block with the inference-profile IDs for that geography, and update the ARN prefix in the IAM policy accordingly.

**Keep the role's actions intact.** While editing the policy, make sure the gateway's IAM role still has `bedrock:InvokeModel`, `bedrock:InvokeModelWithResponseStream` and `bedrock:CountTokens`. That role is the task role on Amazon ECS, and on Amazon EKS it's bound with IAM Roles for Service Accounts (IRSA).